# Briefing: Protection Hooks in the claude-automation-recommender Skill

**Subject.** The claude-automation-recommender skill, part of the claude-code-setup plugin in anthropics/claude-plugins-official, recommends Claude Code hooks that stop edits to certain files.

**Background.** The skill's hooks-patterns reference explains that hooks run commands automatically in response to Claude Code events, and it considers them ideal for enforcement and for automation that ought to happen consistently. It assigns work to three events. Auto-formatting, linting, type checking and post-edit tests go to PostToolUse. Alerts go to Notification. Blocking edits to sensitive files and lock files goes to PreToolUse, the event used by both patterns below.

**Pattern 1: sensitive paths.** The skill recommends a PreToolUse hook that blocks Edit/Write to three kinds of location:

- environment files: `.env`, `.env.local`, `.env.production`
- secret files: `credentials.json`, `secrets.yaml`
- git internals: the `.git/` directory

The stated aim is to prevent accidental secret exposure or git corruption.

**Pattern 2: lock files.** A second PreToolUse hook blocks direct edits to lock files. The JavaScript group is `package-lock.json`, `yarn.lock` and `pnpm-lock.yaml`, and the remaining group is `Cargo.lock`, `poetry.lock` and `Pipfile.lock`. The reasoning differs from the first pattern: these files should change only through the package manager.

**Applying the patterns.** Both are triggered by the presence of the files. A project holding `.env.local` and `yarn.lock`, for instance, matches both.